Three tool calls in a row from Claude Sonnet 5.6 are possible with reasoning between them and also without any. When reasoning can occur there, the model itself judges whether a given result deserves further thought. Only the position of thinking in the turn shifts. This behavior is interleaved thinking, and the model makes the judgment because the feature is part of adaptive thinking on Claude Platform.